**A feedback question after dictating in the Claude mobile app**

*After I spoke a prompt into Claude on my phone, I was asked how it went. Is that normal?*

That is expected. Dictation is the feature of Claude for iOS and Claude for Android that turns your spoken prompt into text, and after you dictate in some languages, Anthropic may ask you how it went. The question applies to some languages rather than all of them, and it may or may not come up, so you won't necessarily see it whenever you dictate. Dictation support for languages other than English is in beta.